Claude Fable 5.2, Fable 5.1, Fable 5, Mythos 5.2, Mythos 5.1, Mythos 5, Opus 5.5, Opus 5, Opus 4.8, Opus 4.7, Sonnet 5.5, Sonnet 5, and Haiku 5.5 support all three forms of machine-readable marking. Each one carries text watermarks in output from first-party surfaces, carries text watermarks in cloud partner output (AWS, Google Cloud, Microsoft Foundry), and supports Content Credentials (C2PA), the signed provenance metadata attached to generated files where file generation is offered.